Before approving a request to let Claude reach another application through a custom-built link, a Claude Enterprise administrator needs to know what that approval covers. Understanding how such a link is built and how it gets added supplies that knowledge. The mechanism involved is remote MCP, where MCP is the open standard underlying connectors, and the thing being approved is a custom connector.